`browserState(ctx)` is a driver's report of the browser in the Anthropic TypeScript SDK's browser toolset, `browser_toolset_20260801`. A driver, which is your subclass of `BetaAbstractBrowserToolset20260801` from the beta helpers, supplies it as a required constructor option rather than as an overridden method. The SDK invokes it after every call, including calls that failed and calls that were refused. Any exception it throws stops the run, so failures have to be caught inside the function.

```ts
super({ ...options, browserState: () => ({ tabs: tabs(), state_changes: backend.drainChanges() }) });
```

Here `tabs()` and `backend` are your own code that reaches the browser.